With a leadership check-in tomorrow, Fatima needs a short verdict on her customer Northwind. She is new to customer success and keeps typing vague requests like "how is this account doing?"

Claude Cowork's account tracking use case has an example prompt she can copy. After pointing Cowork at the folder Accounts / Northwind / health, she pastes:

```
From the usage data, open Zendesk tickets, NPS responses, and success plan for Northwind, write the account health summary to the account folder: call it red, yellow, or green with the reason in one or two sentences, then the two actions to take this week.
```

The prompt names four sources, says where the output goes, limits the status to three colors with a brief reason, and asks for exactly two actions. It works with or without the Sales plugin. Zendesk is set up as a custom connector under Customize → Connectors.